The Anthropic TypeScript SDK (`@anthropic-ai/sdk`) ships with web browser use disabled by default. The reason is credential safety: the default exists to avoid exposing your API credentials for the Claude API. Browsers differ in this respect from the other supported runtimes, such as Node.js 20 LTS or later, Deno v1.28.0 or higher and Bun 1.0 or later, which are listed as supported without this default restriction.